# Checklist: allowing Code Mode in sandboxed Code sessions

Code Mode is an experimental feature of Code in Claude Desktop on 3P. Where sessions use the sandbox, administrators allow it with the boolean key `codeModeWithSandboxEnabled`. Work through this list before turning it on.

**1. Accept the risk.** With Code Mode on, Claude's scripts execute outside the sandbox. A misleading web page or file could lead to a script that has the user's full access and reaches hosts beyond `allowedEgressHosts`.

**2. Check version and channel.** The key exists since version 19.39161.0, and the Admin Console does not offer it.

**3. Look for settings that keep Code Mode off.** It stays off if any of these is true:

- `allowedWorkspaceFolders` is set.
- Built-in tools are limited.
- The app connects through a gateway, a proxy or the Claude API.

**4. Update Claude Code's managed settings.** These can require a sandbox too, on the device or on an SSH host. Every file or profile that does so must set `allowCodeMode` to `true` under `sandbox`:

```json
{
  "sandbox": {
    "allowCodeMode": true
  }
}
```

**5. Review hosts with their own settings.** The same host settings affect `sshHostSandboxUnavailable`, the key that decides whether SSH sessions run when the sandbox cannot start. Where a host's managed settings replace the administrator's, that key applies only if they turn a sandbox on. Where a host's launcher locates Claude Code, it has no effect. Requiring a sandbox in host settings is possible in both cases, though those settings reach beyond SSH sessions.